**`--file` on `ant files upload`**

`--file` on `ant files upload` is a flag of Anthropic's `ant` CLI that natively expects a file path. It accepts the bare path, with no `@` in front. The same holds for other `ant` flags designed to take a path. The `@` prefix serves a different case: inlining a file's contents into a string within a stdin body or a structured flag value.

```sh
ant files upload --file ./scan.pdf
```